Tradeoff levers are the Claude API cost controls that pay for savings with accuracy. There are four kinds: budgets, effort, model choice and multi-model architectures. Each one is evaluated with its measured quality cost shown next to the money it saves, and it goes into a project only after someone explicitly accepts that exchange. Accuracy is never traded for cost silently. This sets them apart from free wins such as prompt caching, which reduce spend without reducing output quality.